Since her team already runs a telemetry collector, a developer at a language-learning app on Claude Enterprise considers rebuilding whole Cowork and Claude Code conversations from log events. The goal is an internal library of good examples for new hires.

It is true that OpenTelemetry logging can capture prompts and responses along with its token, cost, and host metadata. For retrieving the content of Cowork and Claude Code sessions, however, Anthropic recommends the Compliance API. It returns retained per-session transcripts on request.

She needs a Compliance Access Key carrying the relevant scope, passed in `x-api-key`, and the `anthropic-version` header set to an available version such as `2026-10-21`. The local session endpoints return sessions from users' machines, captured while they are signed in with their Claude Enterprise account. The remote session endpoints return Cowork sessions started on claude.ai web or mobile.